**When TAMKO used AI to improve its manufacturing, did the AI actually make the changes on the plant floor?**

No, according to David Humphreys, Chairman and CEO of TAMKO Building Products, a maker of asphalt roofing shingles. He divided the work this way: "Our people made the changes. AI did the heavy lifting of figuring out what to change." He said this about TAMKO's Columbus, Kansas, plant, which makes polyester mat for high-end shingles. There, AI analyzed years of process data, engineering drawings and manuals, and TAMKO staff took the best ideas to the floor, optimizing production settings, installing new equipment and adding automated controls. Humphreys added that AI didn't replace the people who know that line.